**Q: I use Code Mode in Claude Code a lot. When I resume a session, are the script variables from earlier still there? I also once ended up with duplicate artifacts. Was any of that addressed?**

The variables do not survive a resume. Claude Code 2.1.332 (November 25, 2026) improved resuming in Code Mode so that Claude is told up front that its earlier script variables are gone.

The same release improved three other things about Claude in Code Mode: confirming before it discards worktree changes, reading artifact files before it publishes them, and updating an existing artifact instead of creating a second one. The last of these targets the duplicates you saw.